`BetaAnalyticsUsageGroup` is an object type in the Claude API's beta organization analytics usage endpoint, GET `/v1/organizations/analytics/usage`, which reports token usage across a date range. The object carries the dimension values that a single usage row is broken out by. A value is filled in only when its dimension appears in `group_by[]`; for every dimension that is missing from `group_by[]`, the value is null.